Every time Dele wants help turning his nonprofit's annual report into posts and emails, he copies paragraphs out of Google Drive and pastes them into a chat, followed by bits of the style guide. He usually leaves something out.

The Google Drive connector removes that step. Connectors give Claude access to the tools where work is stored, and in the content-repurposing workflow on Claude.ai, connecting Google Drive is the required context step. Once Dele has connected his Drive, Claude can reach both the source content and his previous work, such as the report document and the communication style guide. Claude can study those references so that the new posts and emails match his writing style. In his prompt, Dele tells Claude which document to repurpose and which folder of past work to review.